**Where do I check whether a few people are driving most of our Claude Enterprise bill?**

Look in two places. The Analytics dashboard in your Claude Enterprise account shows spend concentration. The Usage page, found in Organization settings, lists month-to-date spend for each member beside that member's spend limit status. Read together, the two views tell you whether spend is even across your organization or carried by a smaller number of members, and they identify who those members are. This applies to a Claude Enterprise organization on usage-based billing, and the Owner or Primary Owner role gives you access to all analytics.